**Getting a Claude reply with the `openai` Python package**

Printing an answer from `claude-opus-5-6` with OpenAI's Python SDK takes one client and one Chat Completions call. The key is read from the `ANTHROPIC_API_KEY` environment variable, which holds a Developer API key, and `base_url` sends traffic to the Claude API. A system message and a user message go in `messages`. The feature that makes this work is Anthropic's OpenAI SDK compatibility layer.

```python
import os

from openai import OpenAI

client = OpenAI(
    api_key=os.environ.get("ANTHROPIC_API_KEY"),  # Developer API key
    base_url="https://api.anthropic.com/v1/",  # Claude API endpoint
)

response = client.chat.completions.create(
    model="claude-opus-5-6",
    messages=[
        {"role": "system", "content": "You are a helpful assistant."},
        {"role": "user", "content": "Who are you?"},
    ],
)

text = response.choices[0].message.content
print(text)
```